**Porting from the Messages API to Managed Agents. Do I lose search domain lists and location?**

*Our current request puts `blocked_domains` and `user_location` on the web search tool, and I'm worried the agent product has nowhere for them.*

You keep both. On Claude Managed Agents, web search is on by default in the agent toolset, and that toolset has a `web_search` entry. Set `allowed_domains` or `blocked_domains` on that entry to control which sites results come from. The same entry also accepts `user_location`, the setting that localizes results to where a user is.

In the Messages API, these fields sit on the `web_search` tool in the request's `tools`; on Managed Agents, their home is the toolset entry. Not everything carries over, though: web search on Managed Agents comes without `max_uses`, `citations` or `cache_control`.